The audio guide for a science museum sends the same long exhibit catalog with every visitor question. Its developer has been hashing and comparing prompts in his own logs to work out what the prompt cache is doing, and the script keeps growing.

On the first-party Claude API, cache diagnostics is the feature to try. It is generally available there. An application opts in by sending the `diagnostics` object with its request, and no beta header is involved.

Coverage elsewhere is narrower. Amazon Bedrock and Google Cloud Vertex AI do not support cache diagnostics at all. For Claude Platform on AWS and Microsoft Foundry the status is unconfirmed, because the feature's docs page lists neither one. Should the museum deploy on either of those two, the developer needs to test cache diagnostics there before relying on it.